**Working out who performed a compliance activity**

To attribute a record from the Claude Compliance API feed, such as `abuse_decision_received`, inspect its `actor`. A `user_id` with an `email_address` belongs to `user_actor`. An `api_key_id` goes with `api_actor`, an `admin_api_key_id` with `admin_api_key_actor`, and a `service_account_id` with `service_account_actor`. For `unauthenticated_user_actor`, the `unauthenticated_email_address` field is optional. Every one of these five also reports `ip_address` and `user_agent`.

```json
{ "type": "user_actor", "user_id": "user_...", "email_address": "...", "ip_address": "...", "user_agent": "..." }
```